**Q: I'm new to the partner-built Zoom plugin in anthropics/knowledge-work-plugins. I opened the S2S OAuth Basic example in its oauth skill expecting working code to copy. Am I right that it's only a list of pointers?**

Yes, that's right. The file `partner-built/zoom-plugin/skills/oauth/examples/s2s-oauth-basic.md`, where S2S stands for server-to-server, contains no code of its own. For implementation details it sends readers to the oauth skill's `concepts/oauth-flows.md` file and to Zoom's official samples.

It lists four official sample repositories on GitHub:

- https://github.com/zoom/oauth-sample-app
- https://github.com/zoom/server-to-server-oauth-token
- https://github.com/zoom/server-to-server-oauth-starter-api
- https://github.com/zoom/user-level-oauth-starter

To see how an implementation is put together, go to `concepts/oauth-flows.md` and those four Zoom repositories, since the example page itself has nothing to copy.